Claude Tag, Claude working in a Slack workspace, can see when you edit a message after sending it. Each edit sends Claude a note that shows the text before the edit and the text after it. An edit never starts a new task on its own, however. If you want to be sure Claude picks up a correction, state the correction in a new reply in the thread.